Between reading a summary and restarting a Claude API message thread from it, there is one more question when async tools are in use: is any tool call unfinished? Ask it each time threshold compaction (beta, `compact_20260112` edit with `pause_after_compaction` set to `true`) returns its block. The answer comes from the messages you saved yourself, and the search has to cover the very request that hit the token trigger. An unfinished call is one whose most recent `tool_result` block has `status: "running"`.